To send Amazon Bedrock inference from Claude Desktop on third-party (3P) somewhere other than `bedrock-runtime.<region>.amazonaws.com`, an admin supplies a URL, and its host becomes the inference host to allow on the firewall. Model discovery normally goes to `bedrock.<region>.amazonaws.com`. Starting with version 19.28495.1, it moves too when the URL points to your own gateway, but not on devices that use an Amazon Bedrock API key. The setting that holds this URL is `inferenceBedrockBaseUrl`.